**Background agents and other additions in Claude Code 2.0.60**

Background agent support came to Claude Code, Anthropic's agentic coding tool for the terminal, in version 2.0.60. With it, agents run in the background while the user works. The release also added the `--disable-slash-commands` CLI flag, which disables all slash commands (the commands typed with a leading `/`), and it added the model name to "Co-Authored-By" commit messages.

```bash
claude --disable-slash-commands
```